A junior developer at a real estate firm has been told to display property listings during Zoom calls. Working with Claude and the partner-built Zoom plugin from Anthropic's knowledge-work-plugins GitHub repository, he types a request that mixes two products: "show contents in Zoom App via Meeting SDK".

For this question, the plugin's Zoom Apps SDK skill tells Claude to first clarify which experience the user actually wants: inside Zoom, or embedded in their own product.

The clarification comes first because the request names two tools with different purposes. Zoom Apps, built with the Apps SDK, are web apps that run inside the Zoom client. The Meeting SDK embeds the Zoom meeting experience in a developer's own app, outside the client. If the listings should appear inside Zoom, the Zoom Apps SDK fits. If the firm's product should host the meeting UI, the Meeting SDK does.